**How to start documenting a process with `/process-doc`**

The `/process-doc` command in Anthropic's Operations plugin turns an account of a business process into a standard operating procedure (SOP). These steps cover the user's side of the exchange.

1. Install the plugin if it is not already present.

```bash
claude plugin marketplace add anthropics/knowledge-work-plugins
claude plugin install operations@knowledge-work-plugins
```

2. Invoke the command. Its usage line is shown below, and its argument hint is `<process name or description>`, so the text after the command can be either a short name or a fuller account.

```
/process-doc $ARGUMENTS
```

3. Choose how much to supply. Three routes are open: describe the process, paste in existing documents about it, or give nothing but its name. When only a name is given, the skill has Claude ask the right questions to draw out the rest. Whichever route is taken, the skill tells Claude to produce a complete SOP.

4. Skip the polishing. One of the skill's tips is titled "Start messy", and it says that a perfect description is not needed. The user explains how the process works today, and the structuring is left to Claude.

5. Mention the cases that depart from the usual path. The tip titled "Include the exceptions" says that "Usually we do X, but sometimes Y" is the most valuable part to document. A person describing an invoice routine, for example, might add that rush orders are handled in a different sequence, and that remark belongs in the description along with the normal steps.